**Admin here. A user reports Office crashing or hanging with Claude for M365. Which logs, what order?**

Begin with the user: get the time of the problem, which is the key to every other record, and the transcript of what Claude was doing. Then check these in order:

1. **Windows records**: Reliability Monitor for a daily crash and hang timeline, Event Viewer (event 1000 is a crash, 1002 is a hang), and Windows Error Reporting files.
2. **Office Telemetry Log**: add-in CPU and error events. It stays off until an admin enables it.
3. **Your OpenTelemetry collector**: a trace for every user turn.

The Windows and Office records exist on Windows only.